**Q: We run everything on Google Cloud. Is there any structured training from Anthropic for using Claude there?**

Yes. Claude Academy offers a course named "Claude with Google Cloud's Vertex AI". It is organized into eight topic modules, in this order:

1. Accessing Claude with the API
2. Prompt evaluation
3. Prompt engineering techniques
4. Tool use with Claude
5. Retrieval Augmented Generation
6. Features of Claude
7. Model Context Protocol
8. Agents and workflows

The first module includes a lesson on Vertex AI setup, and the last one covers agents and workflows. A team on Google Cloud can therefore follow one course from a first API request through to retrieval, tool use and agent design.